Quicker answers from Claude Mythos 5.2 do not require giving up any of its intelligence or capabilities. Claude Platform can keep the identical model in place and apply a faster inference configuration to it, so output tokens are produced at up to 2.5x the standard rate. That arrangement is fast mode, a premium-priced option for supported models, among them Claude Fable 5.2 and Claude Opus 5.5. Because only the inference configuration differs, choosing it is a decision about speed and cost, with model quality unchanged.